# Symptom: the session says `running`, but its stream has gone quiet

**Product:** Claude Managed Agents, multiagent sessions (beta). Examples use the Python SDK.

**What you see.** The coordinator agent delegated a long research task to a subagent. For some time the session's event stream shows no tool calls, yet `session.status` is still `running`.

**Why it can happen.** Every agent in the session works in its own thread, and session status aggregates them: one `running` thread is enough to make the whole session `running`, even while the coordinator does nothing. The session-level stream is also selective. It is the primary thread, which carries the coordinator's trace and a condensed picture of subagent activity, namely thread status transitions and cross-thread messages. It does not repeat every tool call that a subagent makes.

**How to check.** Take the `session_thread_id` from the subagent's `session.thread_created` event and read that thread directly. Past events come from `GET /v1/sessions/{sid}/threads/{tid}/events`, and live ones from `GET /v1/sessions/{sid}/threads/{tid}/stream`.

```python
history = client.beta.sessions.threads.events.list(thread_id, session_id=session_id)

for event in client.beta.sessions.threads.events.stream(thread_id, session_id=session_id):
    print(event.type)
    if event.type == "session.thread_status_idle":
        print("stopped:", event.stop_reason)
        break
```

**Where to stop reading.** On a per-thread stream, the event to break on is `session.thread_status_idle`. Its `stop_reason` has the same shape as the one on `session.status_idle` and needs the same inspection. Idle does not always mean finished: the thread may be awaiting input, or it may be paused at the session's shared budget with `budget_reached`.

**A second cause.** A dynamic workflow run that is running also keeps the session `running`, even when none of its threads is working.